**I'm logged in with `ant`. Shouldn't the organization-administration endpoints just work?**

No, an ordinary login doesn't cover them. When you run `ant auth login` in the Anthropic CLI, it requests a default set of OAuth scopes (the permissions carried by your token), and privileged scopes are left out of that set. `org:admin`, the scope for organization-administration endpoints on Claude Platform, is one of those, so you have to request it explicitly when logging in.

Requesting it isn't enough by itself, either. The server grants a privileged scope only if your role actually has it, so a user whose role lacks `org:admin` won't receive it by asking. Two conditions therefore apply: the login has to request the scope, and your role has to hold it.